When the AWS or Google sign-in on a remote host yields no working credentials, or the model provider turns the request down, a Claude Desktop SSH remote session fails with `Claude Code on <host> couldn't sign in to your model provider`. In earlier app versions, the same card read `to AWS` at the end. Recovery starts in a terminal on the host, by confirming that the AWS profile or the Google credentials file is present and permitted for that provider. A fresh AWS or Google sign-in on the host comes next, and the user finishes by selecting **Try again**.